**Prerequisites for a one-machine Claude Desktop pilot (Claude for Government)**

A single-machine pilot connects one copy of Claude Desktop to Claude for Government, and three checks come first. The test account must have a seat tier, the assignment that decides which models a member can use and how much. The device must be able to reach Claude for Government. The person running the pilot must have administrator rights.